`http_client` is what you configure in Python, and hand to the MCP transport, to send credentials to a Model Context Protocol (MCP) server that is wrapped as custom tools for Claude Managed Agents (beta). Each other language has its own counterpart for the same job:

| Language | Configure |
| --- | --- |
| TypeScript | `requestInit` |
| Go | `HTTPClient` |
| C# | `AdditionalHeaders` |
| Java | `.customizeRequest()` |
| PHP, Ruby | `headers` |
| Rust | `.custom_headers()` |